The operator of a web service asks a plain question: given the values I type into my config file and command line, when does the login check actually run? The Claude Security plugin's configuration interaction audit finds disabling combinations by answering exactly that, working backward from each enforcement point, the code location where a security check executes.

For each point, Claude extracts the condition under which enforcement runs. It first applies the resolution order, which covers precedence across sources and rules such as last-write-wins, and the normalization writes, in which one option's value rewrites another's. It then expresses the condition over operator-set option values. The reason is that the operator sets the pre-normalization values and reasons about those, so the condition is stated in the terms the operator actually controls.